**We've got five MCP servers in Claude Desktop on 3P and I'd hate to maintain five header scripts. Can one script tell which server is calling it?**

Yes. The app normally runs a `managedMcpServers` entry's `headersHelper` with `CLAUDE_CODE_MCP_SERVER_NAME` set to that entry's `name`, so a single script can serve several servers. Put the variable in double quotes, compare it with the names you expect, and don't pass it to another command:

```sh
#!/bin/sh
case "$CLAUDE_CODE_MCP_SERVER_NAME" in
  wiki)    echo '{"X-Route": "wiki"}' ;;
  tickets) echo '{"X-Route": "tickets"}' ;;
  *)       exit 1 ;;
esac
```

Here `wiki` and `tickets` stand for two entry names, and any other value makes the script stop.